**We already score each incoming job for difficulty. Any use for that with the advisor reminder?**

Yes, use it as a gate. The nudge for the advisor tool (beta on the Claude API) is a user message that reminds the executor model to consult the stronger advisor model. Its trade-off is a higher advisor call rate, which can push trivially simple tasks into a consult they don't need, and advisor calls are billed at the advisor model's rates. If your application already computes a task-complexity signal, send the reminder only when that signal marks the task as needing it. The other remedy is delay: consider raising `NUDGE_TURN`, your loop's constant for the turn before which the reminder goes in, from 2 to 3 so two-turn tasks finish first.